**A model call on our self-hosted Claude Managed Agents server was canceled at around 20 minutes, even though the response never went quiet for long. I assumed only silence triggered a timeout?**

Silence is one of two triggers. `limits.stream_idle_timeout` (`CMA_LIMITS__STREAM_IDLE_TIMEOUT`, default `5m`) watches for a response that delivers nothing, and when that much time passes the server gives up that one attempt.

What you describe matches the other setting, `limits.model_call_timeout` (`CMA_LIMITS__MODEL_CALL_TIMEOUT`, default `20m`). It caps how long one model call can run, and the server cancels the call when the time is up. Retries count toward those 20 minutes, so time spent on earlier attempts reduces what is left for later ones. If your calls legitimately need longer, raise `limits.model_call_timeout` in the settings file and restart the servers.